A property-management firm has a maintenance-ticket agent on Claude Managed Agents, with a client that has run for months. A developer notices that tenants wait while the agent contacts contractors and wonders whether one extra line at session creation would fix it.

That line would be `async_tools={"type": "enabled"}`, which lets the agent keep working and answer messages while calls run. Adding it alone isn't enough, because async tools change how the client must answer tool calls. A session stays `running` while anything else can continue, so a `session.status_idle` event might never come for a call that waits on the client. A client that waits for that event would leave the call unanswered.

Leave async tools off for an existing client until it has been updated for them. The firm should also weigh the price: async tools can add runtime and token cost.